For 3D printing a model that Claude has designed, a user exports either an STL file or a 3MF file. When the goal is instead to use the design in other CAD software, the format to export is STEP. All three formats come from Claude 3D Builds, the feature Anthropic introduced in beta on Dec 21, 2026.